New developers who once needed months to fully understand and contribute to complex codebases could contribute meaningfully within weeks, according to an Anthropic customer case study. They leaned less on senior developers to make sense of the code and reached production contributions sooner. This change was reported at Palo Alto Networks after it adopted Claude on Google Cloud, where it used Claude 3.5 Sonnet and Claude 3.5 Haiku.